Two sisters, one in a different country from the other, both subscribe to Claude Pro. On a call, the younger one asks how Claude could know which features to show each of them, since features are shown according to region.

For its consumer products, such as Claude Free, Pro and Max, Anthropic uses the IP address and other signals to infer a coarse-grained location at the country/region level. It does this for three purposes: to ensure that usage of Claude complies with Anthropic's terms, to prevent abuse, and to show users the features available in their region. The third purpose answers her question.

Neither sister can change this with a setting, because this use cannot be toggled off. The privacy dashboard option they may have seen disables only the optional location use for product features like web search.